Dmitri runs Claude Code in the VS Code integrated terminal and is chasing a failed nightly build. He pasted the entire build log into the prompt, and Claude's reply quoted lines with pieces missing. Three turns later he wanted Claude to look at the log again and was about to paste it a second time.

For very large inputs such as entire files or long logs, the better route in Claude Code is to write the content to a file and ask Claude to read it. Dmitri saves the log as `build.log` and types:

```
Read build.log and find the first failing step.
```

The conversation transcript stays readable, and in later turns Claude can refer to the file by its path. A file matters especially in his setup, since the VS Code integrated terminal can drop characters from very large pastes before they reach Claude Code.